A drone startup in Portland wants a battery-research agent that searches only its own docs and arXiv, with results suited to the United States and Pacific time. The developer has been appending "US" to queries by hand.

Claude Managed Agents (beta header `managed-agents-2026-04-01`) handles both needs on the `web_search` entry of the agent toolset. `allowed_domains` names the only hosts search can reach, and `user_location` localizes the results. With the Python SDK:

```python
client = Anthropic()

agent = client.beta.agents.create(
    name="Battery Research Agent",
    model="claude-opus-5-6",
    tools=[
        {
            "type": "agent_toolset_20260401",
            "configs": [
                {
                    "name": "web_search",
                    "allowed_domains": ["docs.example.com", "arxiv.org"],
                    "user_location": {
                        "type": "approximate",
                        "country": "US",
                        "timezone": "America/Los_Angeles",
                    },
                },
            ],
        }
    ],
)
```

This entry governs search alone; `web_fetch` needs a list of its own. In a cloud environment with `limited` networking, both hosts must also fall within the environment's `allowed_hosts`.